The Task Board example in the UI State and Components Specification, a design spec for the anthropics/claude-agent-sdk-demos email agent, manages tasks under the state ID `task_board`. It renders through `task-kanban.tsx` (drag-and-drop Kanban board), `task-priority-matrix.tsx` (Eisenhower matrix) or `task-timeline.tsx` (Gantt-style timeline). The listener `task-extractor-listener.ts` extracts tasks from emails with action items. The actions are `create-task.ts`, `update-task-status.ts` (moves a task between columns), `set-task-priority.ts` and `complete-task.ts`. Its TypeScript template sets:

```typescript
initialState: {
  tasks: [],
  columns: { todo: [], in_progress: [], done: [] }
}
```